**Wrong request ID in a permission verdict**

A wrong ID is one of the reasons a remote approval through a Claude Code channel has no effect. The channel server, an MCP server relaying tool approval prompts, does emit a `notifications/claude/channel/permission` verdict, but Claude Code finds no open request carrying that `request_id`. It drops the verdict silently, and the local terminal dialog stays open. Channels are in research preview, and Team and Enterprise organizations must explicitly enable them.